**An environment for a coding agent that needs dependencies**

*My Claude Managed Agents agent writes code that depends on third-party libraries. It has no need to browse. What environment config fits, in Python?*

Create a cloud environment with `limited` networking and package managers allowed. Pass the settings as `config`, along with a `name`:

```python
environment = client.beta.environments.create(
    name="quickstart-env",
    config={
        "type": "cloud",
        "networking": {"type": "limited", "allow_package_managers": True},
    },
)
```

Code running in the resulting sandbox can reach public package registries and code hosts. One consequence matters if the agent's job later grows: this config names no allowed hosts, so web search and web fetch yield nothing here until you add hosts to the `allowed_hosts` list. The call sits under `client.beta` because Claude Managed Agents is in beta.